Two people at a regional logistics company want different things from their numbers. Tomás, a depot supervisor, has small routine questions about last week's shipments. Hana, who leads the data team, is preparing a broad analysis for the annual planning meeting. They ask whether a single tool is meant to serve them both.

Spotter by ThoughtSpot, a plugin in the Claude marketplace, is described as covering that range. According to its listing, Spotter is for business and data teams, and its scope runs "from everyday data questions to high-level strategic analyses." Tomás falls at one end and Hana at the other.

The listing also states what the teams are supposed to get: answers and insights "they can trust, validate, and act on." The stated aim is to enable everyone to use data to drive the business forward. These are the listing's claims about ThoughtSpot Spotter.